The GKE track is the route for Claude Gateway on Google Cloud when org policy blocks both ways of handling the Cloud Run invoker IAM check in the anthropics/claude-code Terraform example. The first way is `invoker_iam_disabled = true`. The second grants `allUsers` the `run.invoker` role, works on a normal org, and is rejected by Domain Restricted Sharing orgs. Putting a load balancer in front does not get around the IAM check. That fallback is `allow_unauthenticated = true`, and in a Domain Restricted Sharing org it should be `false`.